**Why srt does not refuse sessions over an unchangeable object**

Blocking every session because of an object the user cannot change would take away the sandbox while leaving that object as open as before. This is the argument in the README of Anthropic Sandbox Runtime (srt) for its behaviour on Windows (alpha). Denying the path for individual commands cannot work either, since such a deny would need to go into the very access list that cannot be written. For these reasons, srt lets sessions start even when a protected path remains readable through an entry that srt itself wrote.